**`inline-tools-2026-09-15` plus `tool_addition`: the exception for fully deferred toolsets**

`inline-tools-2026-09-15` is half of what makes a fully deferred `tools` array valid in the Claude Messages API. The other half is a `tool_addition` block somewhere in `messages`. A request in which every tool has `defer_loading: true` and either piece is missing fails with a 400 error. Meeting both conditions gets the request accepted but carries a cost: the first tool defined by value causes one full prompt cache miss. The header is in beta.